Claude Code's auto mode checks actions such as shell commands that change something. From February 16, 2027, in a session that lacks the server's checks, those are the actions that need your approval or get denied. Read-only actions are unaffected and still run without asking. Most file edits in your working directory also go ahead without a prompt, with protected paths as the exception.